**`PostgresSessionStore` (`postgres_session_store.py`)**

`PostgresSessionStore`, found in `postgres_session_store.py`, is the reference Postgres adapter for `SessionStore`, the protocol the Claude Agent SDK for Python uses to store session transcripts in a backend. It is backed by `asyncpg`, the native asyncio Postgres driver. As reference code, it is not packaged with the SDK and not maintained for production; you copy it into your project and install the driver beside the SDK:

```bash
pip install claude-agent-sdk asyncpg
```